**Q: Control questions in the employment-legal worker-classification skill: what are they?**

There are four, all asked during intake about a proposed engagement. The worker-classification skill in Anthropic's employment-legal plugin has Claude ask who sets the worker's hours and schedule, the worker or the company. It asks where the person will work: the company's office, their own location, or either.

A third question separates direction of process from direction of outcome. Claude asks whether the company will direct how the work is done, meaning methods, process and sequence, or only what the end result should be. The last question is whether the worker will supervise any of the company's employees.